A data engineer paused trace delivery while her team moved its collector to new hardware. With the move finished, she deleted the pause line from her configuration, but the collector still receives nothing.

The setting is `traces.enabled` on `anthropic_beta_telemetry_destination`, the resource that defines an OpenTelemetry destination in the public beta Anthropic Terraform provider. It is a Boolean that sets whether the destination receives traces. It defaults to true on create and cannot be null. That default doesn't return when the line is deleted: if `enabled` is removed from the Terraform configuration, the destination keeps its current value, which in her case is false.

Turning traces back on takes an explicit value:

```terraform
traces = {
  enabled = true
}
```